Users of a mobile app builder see Claude write, "The Android build passed, and iOS is still compiling." Then nothing more ever appears. The agent's loop exits whenever a reply contains no tool request, a rule that worked well until builds moved to the background.

The builds use async tools on the Claude API, in which a custom tool call gets a running result right away and its output later. On models that support async tools, Claude may end its turn with a call still running, for instance to report on one call while another continues, or to answer the user. Such a response has a `stop_reason` of `end_turn` and no tool call. It is a normal step in the conversation, and the work isn't over.

A loop that quits at this point never delivers the iOS result. The exit condition needs a second part: continue until no call is running.